A school timetable solver saves whatever Claude returns and retries automatically when no schedule appears. On one hard term, Claude was still reasoning when the output limit cut the response off. The retry sent that partial reply as the last message and got a 400 error from the Claude API:

```text
messages.{i}: The final block in an assistant message cannot be `thinking`.
```

A request can't close on an assistant message whose last block is a thinking block, the block that holds Claude's reasoning. Cut-off responses are a frequent source.

The retry logic has two valid options. It can append a `user` message after the partial reply. It can also delete the cut-off message and resend the request with a larger `max_tokens`, the limit that thinking and text count against together.